**Q: After updating Claude Desktop, our users hit a configuration error at sign-in. We haven't touched the device policy in ages. What changed?**

Check the "Required organization" value in your device policy. Claude Desktop v1.49585.0 (2026-09-08) changed how an invalid value there is handled. Earlier versions ignored it, so a mistake could sit in the policy while sign-in carried on. From v1.49585.0, an invalid "Required organization" value blocks sign-in with a configuration error, and that error is shown in the diagnostic report. Open the report on an affected device to see whether this is the cause, and if it is, correct the value in the policy.